A self-hosted sandbox in Claude Managed Agents (beta) runs the agent's tools on infrastructure you control, and securing that sandbox falls to you. Both isolation and hardening are your job. The alternative is a cloud environment, where Anthropic secures the sandbox instead. Picking one over the other changes who does the securing, but two things stay the same either way: the compliance coverage of Managed Agents, and the length of time it keeps session history.